**Rules for the `modelCatalogUrl` value**

`modelCatalogUrl`, the Claude Desktop on 3P (third-party) key that points the app at an internal mirror of Anthropic's signed model catalog (since version 2.110.0, not available in the Admin Console), comes with strict handling. Use an `https://` URL, and note that the app does not follow redirects. A catalog copy that was edited or re-signed is refused, and the app keeps its last good one. An invalid value turns the catalog fetch off, and the app does not fall back to `downloads.claude.ai`.